**`/reload-skills` and `SessionStart` hook outputs in Claude Code 2.1.152**

`/reload-skills` is a command added in Claude Code 2.1.152 that re-scans skill directories without restarting the session. The same version gave `SessionStart` hooks two new abilities. A hook can return `reloadSkills: true` to re-scan skill directories, which makes skills installed by the hook available in the same session. It can also set the session title via `hookSpecificOutput.sessionTitle`, on startup and on resume.